A weather-alert agent for farmers has been running with an API key allowed anywhere in its outbound requests. The developer learns that the forecast service reads the key only from a header and wants to narrow things without stopping the job.

In Claude Managed Agents (beta, header `managed-agents-2026-04-01`), the key is an environment variable credential in a vault. Its `injection_location` object has two booleans, `header` and `body`, which control where the secret replaces its placeholder. Updates merge field by field, so this change disables body substitution and leaves `header` as it was:

```json
{"injection_location": {"body": false}}
```

A running session receives the change the same way as a secret rotation. Its credentials are re-resolved without a restart, and the new locations apply to subsequent outbound requests. An update that would disable both locations returns a 400 error, and a placeholder left in a disabled location is sent on literally.